**Q: New to this. Could someone show me the smallest sensible Dockerfile for a Claude Code self-hosted runner?**

This minimal starting point for self-hosted environments (public beta on Team and Enterprise plans) installs base packages, downloads the `claude` binary, sets system-wide git values and makes `claude` the entrypoint:

```dockerfile
FROM debian:bookworm-slim
ARG CLAUDE_CODE_VERSION
RUN apt-get update && apt-get install -y --no-install-recommends git curl ca-certificates openssh-client jq python3 \
 && rm -rf /var/lib/apt/lists/*
RUN curl -fsSL "https://downloads.claude.ai/claude-code-releases/${CLAUDE_CODE_VERSION:?set with --build-arg CLAUDE_CODE_VERSION}/linux-x64/claude" \
      -o /usr/local/bin/claude && chmod +x /usr/local/bin/claude
RUN git config --system user.name "Claude" \
 && git config --system user.email "noreply@anthropic.com" \
 && git config --system --add safe.directory '*'
ENTRYPOINT ["claude"]
```

Supply the version at build time with `--build-arg CLAUDE_CODE_VERSION`. Add your repositories' toolchain on top, and keep `python3` on `PATH` if the image serves Claude Tag sessions.